Before her lab adopts anything new, a marine biology postdoc likes to read exactly what it exposes. She is considering linking Claude to an image analysis service for counting fish in survey footage, and she wants to know which tools deal with chats, past conversations and publishing a workflow.

In the Roboflow plugin for Claude, listed in the Claude marketplace, four tools carry the `agent_` prefix:

```
agent_chat
agent_conversation_get
agent_conversations_list
agent_workflow_publish
```

One is named for chat, two for conversations, and one for workflow publishing. The spelling differs between the conversation tools: `agent_conversation_get` is singular, while `agent_conversations_list` is plural. The marketplace page gives the names without descriptions or parameters, so the names are what she can record in her notes. Roboflow's listing says an agent gains its tools once connected.